AWS CLI commands work fine on a developer's machine at a bakery-supply wholesaler, using a profile named `orders-dev`. Her Python reorder agent, started from the same terminal, can't obtain the IAM role's credentials.

The SDK client for Claude Managed Agents on Amazon Bedrock (beta) normally finds credentials through the default AWS credential chain. When it can't get a role's credentials, there are two remedies, tried in order.

The first is upgrading to the latest version of the SDK. If the problem remains, AWS CLI version 2 can load the profile's credentials straight into the shell:

```bash
eval "$(aws configure export-credentials --profile orders-dev --format env)"
```

The value after `--profile` is the name of her own profile. She then starts the program from that shell. The loaded credentials take priority over `AWS_PROFILE` there, and once they expire she reruns the command and restarts the program.